`prefix_mismatch_behavior` set to `"error"` is the setting to use when testing a library, proxy or gateway that forwards Claude API requests. It concerns the prefix check, which fails when a change to the system prompt, tools or an earlier message has made later thinking invalid. With the value `"error"`, every Claude model with preserved thinking gives the error, so a test reveals rewrites that invalidate thinking.